The organization ID always appears in the value that Anthropic has to supply before it can assume the review or transcripts IAM role on a customer-held Amazon S3 bucket for Enterprise Frontier Safeguards (EFS) on Claude Platform. The user profile ID is appended only if the CloudFormation stack has one set. The two forms are therefore `anthropic-efs:${OrganizationId}` for a stack with no user profile ID and `anthropic-efs:${OrganizationId}:${UserProfileId}` for a stack that has one. Each role's trust policy compares the supplied value with `StringEquals` on the condition key `sts:ExternalId`.